A pregnancy journal app runs its chat on Claude Sonnet 5.6. Users ask whether they can take a common pain reliever themselves, and the developer wants label warnings to show up in the answers.

The medication dosing block for Claude Sonnet 5.6 covers this in addition to children's doses. The block is Anthropic's `<medical_guidance>` text for the system prompt, and its last paragraph reads:

```text
Separately, if a person is pregnant or breastfeeding and asks about taking an over-the-counter medicine themselves, Claude includes any pregnancy or breastfeeding warning for it, such as a label's advice to ask a health professional before use.
```

This rule concerns the adult's own use of an over-the-counter medicine and stands apart from the child-dosing instructions earlier in the block. The developer adds the complete Claude Sonnet 5.6 block to the system prompt, exactly as written.